A logistics startup runs long-lived agents that track shipments and remember details between runs. The engineer has turned on encryption with the company's own key and is listing which agent data falls under it: the agent setups, the run histories, the remembered notes.

On Claude Platform, customer-managed encryption keys (CMEK) encrypt Claude Managed Agents (beta) data with the customer's key. The coverage includes agent configurations, environments, webhooks, and sessions along with their events. It also includes memory stores (beta), with their memories and memory versions, and dreams (research preview). The engineer can mark all of these as under the company's key. One Managed Agents item goes in the other column: vault credential values, such as OAuth tokens and client secrets, are encrypted with Anthropic's key.